# Code review: deploying an organization-scoped key that replaces a workspace key (Claude API, Python SDK)

**Context.** The author is replacing a workspace key, the legacy Claude Platform key type, with a service account key scoped to the organization. The new secret is already in `ANTHROPIC_API_KEY`, and the code is unchanged:

```python
client = Anthropic()  # reads ANTHROPIC_API_KEY

message = client.messages.create(
    model="claude-opus-5-6",
    max_tokens=1024,
    messages=[{"role": "user", "content": "Hello, Claude"}],
)
```

**Comment 1: the workspace header is missing.** Updating the environment variable is right, since deployment means replacing the old key wherever the integration reads it, typically `ANTHROPIC_API_KEY` or a secrets manager entry. An organization-scoped key also requires `anthropic-workspace-id` on every Claude API request. Without it, this call returns a 400 `invalid_request_error`. The fix:

```python
message = client.messages.create(
    model="claude-opus-5-6",
    max_tokens=1024,
    messages=[{"role": "user", "content": "Hello, Claude"}],
    extra_headers={"anthropic-workspace-id": "wrkspc_01AbCdEfGhJkLmNpQrStUvWx"},
)
```

**Comment 2: reconsider the scope.** A replacement key should be scoped to the old key's workspace unless the integration needs more than one. If this service uses a single workspace, a key scoped to it lets requests omit the header.

**Comment 3: the rollout plan deletes too early.** The migration order is to decide the key type, create the new key, deploy it, and retire the old one. The author's plan deletes the workspace key right at deployment. Disable it first on the Claude Console's API keys page (`platform.claude.com/keys/api-keys`), verify that requests succeed, and delete it afterward.